Whose stream is involved decides which Zoom Video SDK component a developer reaches for, according to the Linux guide in the partner-built Zoom plugin. Receiving what another participant sends, such as their video, is done by subscribing through `user->GetVideoPipe()->subscribe()`, and objects of that kind are called Pipes. Acting on your own media, such as turning on your camera with `videoHelper->startVideo()`, goes through the objects called Helpers.